Standard cost cannot tell an estimator whether the last job made money, so a quote that rests on it has to say so. The exact wording used is "standard cost (3rd preference, no actual-cost comparable)", and it applies when actual cost from closed work orders is unavailable and the buildup falls back to standard cost. This rule belongs to the quote-build skill, which prices make-to-order jobs in Anthropic's Claude for Manufacturing plugin.